**Q: What does the international-expansion skill in Anthropic's employment-legal plugin have me ask the CFO and tax counsel?**

It drafts four questions for them.

1. Given the number of hires planned over 12 months, at what headcount does entity setup become more cost-effective than an EOR (employer of record), accounting for EOR markup, setup costs and ongoing compliance burden?
2. If the roles carry permanent establishment (PE) risk, do they create a taxable permanent establishment in the country, and if so, does that change the entity timeline?
3. If the company starts with an EOR and converts to an entity later, what are the transition risks for employees already on the EOR?
4. Who is the preferred EOR provider for this country, and has its local compliance track record been vetted?